A line such as `Usage(input_tokens=25, output_tokens=13)` in a Python console is the exact token usage of one Claude API request: 25 tokens of input and 13 tokens of output. The Anthropic Python SDK attaches this information to the response of `client.messages.create()`, and printing the response's `usage` property displays it.

```python
message = client.messages.create(...)
print(message.usage)
# Usage(input_tokens=25, output_tokens=13)
```

In this snippet `client` is an `Anthropic()` instance, and `...` stands for the request parameters.